**Q: Sales ops question: claude-tag-plugins has both HubSpot and Salesforce, right?**

It does. The `anthropics/claude-tag-plugins` repository offers two CRM plugins for @claude (Claude Tag), one for each product. The `hubspot` plugin covers contacts, companies, deals and tickets, along with CRM search and associations. The `salesforce` plugin can query records, perform CRUD (create, read, update, delete) operations on objects, describe schema and make composite requests. They are independent plugins, so a workspace that runs on only one of the two CRMs can install that plugin and leave the other out.